The Activity Feed consists of activity records that can be read through the Compliance API, the API that reads records for audits. A Claude Console organization reads them with a Console Admin API key, the type of key that manages the whole organization and that only admins create. The timing condition matters: it is a key created after the Compliance API is turned on that can read these records.